"What do I actually need in hand when a customer clicks Start?" asks a developer at a moving company. Her feature builds a packing inventory and refines it as the customer adds rooms, so it has to keep state and show activity along the way.

That click corresponds to starting a session in Claude Managed Agents, at `/v1/sessions`. Three things come together there:

1. The ID of an agent created beforehand with `POST /v1/agents`, which holds the model, system prompt, tools, MCP servers and skills.
2. An environment, the template at `/v1/environments` that defines the configuration for container provisioning.
3. Initial instructions, such as the customer's first list of rooms.

The resulting session is a stateful interaction with the agent, and it produces an event stream that her interface can follow. Later additions are sent to the same session as `user.message` events.